**Q: I administer Claude Code for my team and deploy hooks through managed policy settings. Can a developer switch them off with `disableAllHooks`?**

No. `disableAllHooks` is the setting that temporarily turns hooks off without removing them, and it respects the managed settings hierarchy. When you have configured hooks through managed policy settings, a developer who sets `"disableAllHooks": true` in user, project, or local settings can't disable those managed hooks.

Only `disableAllHooks` set at the managed settings level can disable managed hooks. If you want to pause them yourself without deleting their definitions, the managed level is where the setting has to go.